**Can one agent session use plugins that live in different folders?**

*I keep one plugin in my repo and another, shared across projects, elsewhere on my machine. Do I have to copy them into one place before the Claude Agent SDK can use both?*

No copying is needed. The `plugins` option of the Claude Agent SDK takes a list, and every entry has `type: "local"` plus its own `path`. A plugin is a directory that adds skills, agents, hooks or MCP servers. One entry can be project-relative while another points somewhere else entirely, such as your home directory. In Python:

```python
from claude_agent_sdk import ClaudeAgentOptions

options = ClaudeAgentOptions(
    plugins=[
        {"type": "local", "path": "./my-plugin"},
        {"type": "local", "path": "/absolute/path/to/another-plugin"},
    ]
)
```

Relative paths resolve against the `cwd` option. Write home-directory paths out in full, because the SDK doesn't expand `~`.